**Two teams watch one incident, and only one hears about it**

At a logistics company, the database team and the customer-communications team each have an agent subscribed to new incidents, both through a relay that Priya administers. The second team kept missing alerts. Her relay dropped anything whose event identifier it had seen before, across all subscribers.

Under the Model Context Protocol Events Extension (SEP-3415, created 2026-10-05, status Final), the `eventId` in a webhook body identifies the upstream event. When one event matches two subscriptions, it produces two deliveries, and both are to be processed. A receiver that deduplicates by `eventId` MUST scope the check to the subscription, which the `X-MCP-Subscription-Id` header names.

Priya changes her key from `evt_789` alone to the pair (`sub_a3f1c8e2b0d49f7e`, `evt_789`). The other team's subscription has a different `id`, so its copy of `evt_789` now passes through.